"Can I just send `page=2`?" asks a contractor wiring Claude Code usage figures into a hospital scheduling vendor's internal portal. The Claude Code Analytics API, available with Admin API credentials, has no page numbers. Its optional `page` parameter is a string that takes a cursor, an opaque token marking where the previous response ended. The token arrives in that response's `next_page` field, and the portal should copy it unchanged into the following request:

```bash
curl "https://api.anthropic.com/v1/organizations/usage_report/claude_code?starting_at=2025-09-08&page=page_MjAyNS0wNS0xNFQwMDowMDowMFo=" \
  -H "anthropic-version: 2026-10-21" \
  -H "x-api-key: $ANTHROPIC_ADMIN_KEY"
```

The first request for a day carries no `page` value, since no cursor exists yet. Follow-up requests still include the required `starting_at` date. Because the token is opaque, the portal has no reason to decode it or construct its own.